**Q: If a report has both HubSpot deals and accounting data, the revenue figure should come from accounting and not from deal amounts. Do I have that right?**

You do. The report-builder skill in Anthropic's small-business plugin warns Claude that CRM deal values are forecasts. When a report mixes CRM and accounting data, the skill says that "revenue always comes from the books," meaning the connected accounting ledger. HubSpot still supplies pipeline metrics such as deal counts by stage, win rate and weighted pipeline, but its deal values do not stand in for revenue. The skill adds a labeling rule for these mixed reports: Claude should say which source each number came from.